Every morning a security engineer at a software company spends his first hours sorting new vulnerability findings by importance and confirming that everything is healthy, and on busy days the sorting slips to the afternoon. He would like this to happen on time whether or not he gets to it. Tenable Hexa AI, which is powered by Claude, lets an autonomous fleet of AI agents run on a scheduled cadence, meaning at set, recurring times. On that schedule the agents automatically handle daily vulnerability triaging (the sorting he does by hand), health checks and routine tasks, without human delay. Because the work is tied to the schedule, it does not wait for him to be free. Hexa AI is the agentic AI engine of the Tenable One Exposure Management Platform.